If a team reaches Claude through a cloud platform, the question of which people may use it is answered in the team's cloud account. An administrator who wants to let one person in, or keep another out, works with that account's access controls. One such control is identity and access management (IAM).